**Q: Two admins on my team both edit Claude Tag Bundles through the API. What happens when their changes overlap? Also, one Bundle gives us a 400 whenever we update it. Why might that be?**

The later of two updates wins. That rule holds for three beta endpoints that change a Bundle, the set of grants Claude Tag attaches to Slack channels or workspaces:

- Update Bundle: `POST /v1/organizations/claude_tag/bundles/{bundle_id}`
- Update Bundle Plugins: `POST /v1/organizations/claude_tag/bundles/{bundle_id}/plugins`
- Update Bundle Repositories: `POST /v1/organizations/claude_tag/bundles/{bundle_id}/repositories`

As for the error, one documented cause is that some Bundles are managed in claude.ai. An update of such a Bundle through any of these three endpoints returns 400.